Not every rate limit group has model names: the `batch` group's `models` is null, so Python code that joins them must test the value first. This script collects a Claude workspace's overridden limiter types per group and needs no paging logic, since iterating pulls more pages as needed.

```python
workspace_id = "wrkspc_01JwQvzr7rXLA5AGx3HKfFUJ"

for entry in client.organization.workspaces.rate_limits.list(workspace_id, include_inherited=True):
    label = ", ".join(entry.models) if entry.models else entry.group.type
    own = [limit.type for limit in entry.limits if limit.source.type == "workspace"]
    print(label, own)
```

Inherited limits carry `organization` instead. The method is the Python SDK's `client.organization.workspaces.rate_limits.list`, which calls the Rate Limits API with Admin API credentials.